Listing only the bare tunnel domain on a server certificate falls short of the certificate requirements for MCP tunnels on Claude Platform (research preview). The certificate matters even though the proxy's listener speaks plain WebSocket, since a TLS layer called inner TLS runs within that WebSocket stream and uses it. For a manually provisioned Helm install, the line `subjectAltName = DNS:${TUNNEL_DOMAIN},DNS:*.${TUNNEL_DOMAIN}` in the OpenSSL extension file names both forms. The second one supplies the mandatory SAN (subject alternative name) entry, `*.<tunnel-domain>`.